Two colleagues, Lucía and Owen, each have a proposal (SEP) for the Model Context Protocol (MCP). A Working Group sponsors hers and the Core Maintainer group sponsors his. They compare notes and find that their next steps differ.

MCP SEP-3398 (Release Cycle Updates, accepted 2026-10-14) accounts for the difference. A proposal sponsored by a Working Group gains a group approval stage, so Lucía needs that approval first. A proposal sponsored by the Core Maintainer group may proceed directly to upstream submission, so Owen has no such stage.

After that the paths match. Both proposals are reviewed in the seasonal Core Maintainer review window, so Owen's shorter route still waits for it. In both cases the named sponsor stays accountable for the proposal's status and its implementation duties.